**Pairing an enum value with its display name in MCP**

Showing "Red" to a user while the underlying value is `#FF0000` takes a two-property object in a titled Model Context Protocol (MCP) enum schema:

```json
{ "const": "#FF0000", "title": "Red" }
```

The value goes in `const` and the display name goes in `title`. Both are strings, neither may be left out, and a third property makes the object invalid. Objects of this shape are the `anyOf` entries of the two titled definitions, single-select and multi-select, in the meta-schema proposed by SEP-1330 (created 2025-08-11), which is preserved as a historical record of the accepted design.